The benefits of the efficiency-first approach, in which a Claude Platform project starts on Claude Haiku 5.5, are quick iteration and lower development costs. For many common applications it is often sufficient. The approach works best for:

* initial prototyping and development
* applications with tight latency requirements
* cost-sensitive implementations
* straightforward tasks that run at high volume

Upgrading from Claude Haiku 5.5 is reserved for specific capability gaps found in testing.